**Can I get tokens straight back in the redirect, implicit style, when users sign in with Claude? That's how my old single-page app did it.**

No. The discovery document for signing in with Claude (currently beta) lists `code` as the sole response type, so the redirect brings an authorization code rather than tokens, and `query` is the sole response mode. The supported values are:

| Field | Value |
| --- | --- |
| `response_types_supported` | `code` |
| `response_modes_supported` | `query` |
| `grant_types_supported` | `authorization_code`, `refresh_token` |
| `code_challenge_methods_supported` | `S256` |
| `authorization_response_iss_parameter_supported` | `true` |

Configure your client for the `authorization_code` grant, and set its code challenge method to `S256`, since no other method is listed. The only other grant type on offer is `refresh_token`.